While mapping out a research workflow, a consultant considers handing one helper both jobs: run the web commands and open the notes saved on his computer. The helper he has in mind is `parallel-subagent`, which is included in the Parallel plugin for Claude. Its description in the marketplace listing is short: "Runs parallel-cli commands and returns output. Cannot read files." The first sentence covers half of his plan, since the subagent executes commands of parallel-cli, the Parallel command-line tool, and passes back what they produce. The second sentence rules out the other half, because reading files is outside what the subagent can do. The consultant can count on `parallel-subagent` for running the commands and returning their output, and he has to arrange for his notes to be read some other way.